After revising the expense-report workflow that his whole accounting firm uses in Claude, Henrik drafted an all-staff message telling people to remove the old one and install the new one. Meanwhile a colleague complained that she still saw last month's behavior.

The message isn't needed, and the complaint has a simple cause. For a skill or plugin published to a Claude Team or Enterprise organization's library, users stay on the currently approved version until a new one is approved. Henrik's firm has Publishing set to "Requires review," and his update is still waiting on the "Requests" tab of Organization settings > Plugins & skills.

Once an Owner, or someone whose role has Libraries set to "Can manage," approves the new version, everyone who uses the item receives the update automatically.